Campaign briefs can be drafted each weekday morning without a new prompt. At 9 am, Claude Cowork can look in a Campaigns folder for new strategy-notes files, apply a saved skill such as /campaign-brief to each, and put the brief and kickoff deck in a subfolder named for that campaign. Claude can reach a local folder only while the computer is on and awake and the Claude desktop app is open. This automation is a scheduled task, set up from Scheduled in the sidebar or by asking Claude.